`k12-lesson-plan-creation` lessons, built by Anthropic's skill for Claude for Teachers, match student tasks to the skill that the standard names, and the match works in both directions. Decoding, spelling and writing skills happen on paper, where students read and write real words on a student page. Listening and speaking skills get spoken, pointed, sorted, drawn or circled responses. The output contract adds that the lesson's scope statement binds every task that follows it.